**Q: What exactly is a "workload authorization grant" in Claude Managed Agents? I run an MCP server and a customer mentioned it.**

It is a short-lived JSON Web Token (JWT) that names one agent in Claude Managed Agents and the organization that the agent belongs to. Anthropic posts this JWT to the token endpoint of your OAuth authorization server. Your server verifies it and responds with an access token for your MCP server. The result is that an agent reaches your MCP server under its own identity. Your work sits on the receiving side: configure the authorization server to accept these grants, check each one, and issue tokens. The feature is in beta on the Claude API and is available by request.